Security posture is the claude.ai feature, under Organization settings, that evaluates an organization's Claude settings against the security controls Anthropic recommends. It works from a list of controls, each one a recommended setting or practice such as single sign-on, and assigns every control on that list a result. The feature reports and does nothing more to the configuration: a setting has the same value after the evaluation as it had before.